**Decision guide: which Chargebee plugin tool is named for which record**

The Chargebee plugin, listed in the Claude marketplace as "Live billing intelligence for your revenue team", gives Claude a connection to a user's live subscription, invoice, customer and payment data in Chargebee. This guide sorts the plugin's lookup tools for those records by what their names refer to.

*If the record is a customer,* four tools apply. One is named for email, `customer_lookup-fetch_customers_via_email_tool`, and one for company, `customer_lookup-fetch_customers_via_company_tool`. The other two are `customer_lookup-retrieve_customer_tool` and `customer_lookup-list_customers_tool`.

*If the record is a subscription,* there are three tools. The name `subscription_lookup-retrieve_subscription_tool` refers to a subscription in the singular. The name `subscription_lookup-list_subscriptions_for_customer_tool` ties the list to a customer, while `subscription_lookup-list_subscriptions_tool` names no such scope.

*If the record is an invoice,* the choice is among four tools. One retrieves: `invoice_lookup-retrieve_invoice_tool`. Three list: `invoice_lookup-list_invoices_by_customer_tool`, `invoice_lookup-list_invoices_by_subscription_tool` and the unqualified `invoice_lookup-list_invoices_tool`.

*If the record is a payment intent,* only one tool exists in that group, `payment_intent_lookup-retrieve_payment_intent_tool`. No list tool appears under the `payment_intent_lookup` prefix.

One detail of spelling is easy to miss. The customer-scoped subscription tool ends in `for_customer_tool`, whereas the customer-scoped invoice tool ends in `by_customer_tool`.